When an organization admin edits a self-managed GitLab configuration, the Claude Compliance API keeps before-and-after values only for the settings that the edit changed. For example, an update that alters just the port records `previous_port` and `port`, and does not record the pairs `previous_display_name`/`display_name` or `previous_is_active`/`is_active`. In the feed at `GET /v1/compliance/activities`, such an edit appears as a `GitlabConfigurationUpdated` object with the type `gitlab_configuration_updated`.